For aggregation-prone stretches, the developability reference of Binder Gauntlet (Anthropic's binder skill in anthropics/life-sciences) uses sliding-window mean Kyte–Doolittle hydrophobicity, window 5–7, together with β-propensity. It flags windows that are high in both and not buried in the model. If Aggrescan3D, CamSol, TANGO/WALTZ or NetSolP is installed, and licensed where required, Claude is to run it and say which; otherwise the result is labelled "heuristic only". The reference notes that TANGO, CamSol and NetMHCIIpan carry academic/commercial restrictions, while Aggrescan3D standalone and NetSolP are openly distributed.